Memory, bash, text editor, computer use, browser use and wait are client tools on the Claude API: Anthropic defines their schemas and your application executes the calls. These `type` values work without a beta header:

- Memory: `memory_20250818`
- Bash: `bash_20250124`
- Text editor: `text_editor_20250728`, `text_editor_20250124`
- Computer use: `computer_toolset_20260801`
- Browser use: `browser_toolset_20260801`
- Wait: `wait_20261101`

The wait tool belongs to the async tools feature.